An operations lead asks a connected AI agent to find what was said about next quarter's plan. One meeting she remembers recording is missing from the results, and she wonders whether something broke.

If that meeting is restricted, Minutes Conversation Memory is behaving as its Claude marketplace listing describes: restricted meetings are excluded from agent results by default. An ordinary search by an agent does not return them.

Explicit access is possible, but it requires three things together. The first is a trusted launch policy. The second is a per-call request, so access is asked for on the individual call. The third is a durable audit record. To have the agent read that meeting, the operations lead needs all three in place; otherwise the default exclusion continues to apply.